**Predicting what a claude.ai save does to a pinned plugin**

*Sometimes our admin's saved version reaches members and sometimes it sits there. What's the rule on Claude Enterprise?*

Two things decide it for a pinned, organization-owned plugin: where the pin was last set, and which version was newest before the save.

- **Pin last set through the Plugins API:** the saved version is stored and not served until someone chooses it, whatever was newest.
- **Pin last set in claude.ai, newest version was the served one or a waiting one** (stored and waiting for its content scan): the saved version might become served without anyone choosing it. `served_version_pinned` stays `true`.
- **Pin last set in claude.ai, newest version was something else,** such as an unserved API upload: the saved version is stored and not served until chosen.